**Keeping control over hooks the control plane sends**

Hooks that arrive from Anthropic's control plane in a Claude Code self-hosted environment (Team and Enterprise public beta; installed by runners on v2.1.229 or later) remain subject to the managed settings Claude Code applies. An operator who doesn't want them to run can set `disableAllHooks` in those managed settings. They also fall outside the hook categories that stay loaded under `allowManagedHooksOnly`.